A payroll run that has not been processed has paid no one yet, so a month-end close in Anthropic's Small Business plugin drops it and leaves it to `payroll-prep`. Contractor figures carry a different limit, since they include US contractors alone. A non-zero contractor row gets a footnote stating that limit, and a business paying international contractors is told of the absence. Both rules govern how the month-end-prep skill handles Gusto.